**I've just become the facilitator of an MCP Working Group. What do we have to do to count as active?**

SEP-1302 (created 2025-08-05, now Final and preserved as a historical record of Model Context Protocol governance) gives your group two ways to meet expectations. You can make progress at least monthly towards at least one SEP, meaning an MCP proposal, or one spec-related implementation. Alternatively, the group can hold maintenance responsibilities for a Project. Either one is enough.

One duty falls on you specifically. The Facilitator, the informal role that shepherds or speaks for the group, is responsible for fielding status update requests from community moderators or maintainers. If the group has several Facilitators, the responsibility applies to them too.